`error_code` takes one of seven values in the Claude API's advisor tool (beta), which lets an executor model get guidance from an advisor model mid-generation. The field appears inside an `advisor_tool_result_error` when an advisor call fails. Its values are `max_uses_exceeded`, `too_many_requests`, `overloaded`, `prompt_too_long`, `execution_time_exceeded`, `model_not_found` and `unavailable`. The first six each name a specific cause, while `unavailable` covers any other advisor failure.